A team building a market research tool handles refusals in two ways. Some requests are resent by hand to a second model, and others let the API switch models by itself. The developer assumes that each path needs its own cleanup code.

With Resumable Messages, a beta feature of the Claude API (header `resumption-2026-10-08`), one set of rules covers both paths. The fallback block rules apply after a retry with the resumption token lets another model take over the turn, and also after a server-side fallback. The `fallback` block is a content block that marks where the other model's output begins.

In either case, the tool returns every complete block as received, keeps the beta header on later requests, hides the earlier copy of any text that the new model starts again, and never runs a tool call that the API skipped.